`BetaMessageBatchSucceededResult` is the variant of `BetaMessageBatchResult` that the Claude API uses when a request in a Message Batch was processed successfully. Its `type` field has the value `"succeeded"`. Its `message` field, of type `BetaMessage`, carries the model's output for that request. The object appears as the `result` value on a line of the `.jsonl` file streamed by the Retrieve Message Batch results endpoint.